**Azure cloud** is a field on the **Microsoft 365** card of the Claude for Government Config page, where the Claude Desktop Microsoft 365 connector is configured. It names the cloud that the agency's Microsoft tenant is in. **Commercial** is right for most tenants, and that includes Microsoft 365 GCC, the standard Government Community Cloud. Pick **US Government GCC-High** or **US Government DoD** only when the Microsoft tenant is in one of those two clouds.